# Troubleshooting: Claude Code reports a skipped retention sweep

**Symptom.** Your OpenTelemetry backend receives `claude_code.retention_sweep` events (Claude Code v2.1.227 or later) that have no deletion counts, and `result` is `"skipped"` instead of `"complete"`.

**Cause.** The retention sweep is the cleanup that deletes transcripts and other application data older than `cleanupPeriodDays`. Claude Code pauses it when the retention period can't be determined safely. Counts come only with `"complete"` events, while `skip_reason` comes only with `"skipped"` ones.

**Diagnosis.** Look up the `skip_reason` value:

| `skip_reason` | What happened |
|---|---|
| `"settings_unknowable"` | Reading or parsing a settings source failed, so `cleanupPeriodDays` or `desktopSessionCleanupPeriodDays` might hold a value that Claude Code can't see. |
| `"settings_invalid_key_set"` | The settings fail validation while one of those two keys is explicitly set. Using the default could delete or keep files contrary to that setting. |
| `"user_source_disabled"` | User settings were left out, for instance through the `--setting-sources` flag or the SDK's `settingSources` option, and none of the enabled sources supplies `cleanupPeriodDays`. |
| `"remote_settings_unknowable"` | A session in the Code tab of Claude Desktop, on a third-party deployment, asked for server-managed settings and got no usable response, so `cleanupPeriodDays` may have a value Claude Code can't see. |

**Fix.** For the first two values, run `/status` on the affected machine and correct any settings error it lists. A later session can then carry out the sweep.

**Managed fleets.** If managed settings define `cleanupPeriodDays`, that value pins the retention period. The sweep then goes ahead even when a settings file in a lower-priority scope is broken or invalid.